**Someone told me there's a way to run Claude Security right inside Claude Code, and you don't have to be an Enterprise customer. True?**

That is correct. Anthropic offers a Claude Security plugin for Claude Code, and it is available in beta for all Claude Code users. The plugin covers scanning for vulnerabilities, validating the findings, and patching, all directly within Claude Code. It keeps all of the code inside your own environment while it works. The plugin runs only on the models available in your Claude Code account, since Claude Mythos 5.1 scans are limited to the Claude Security app on Claude.ai.